`client.Beta.Organization.Analytics.Skills.List` and `client.Beta.Organization.Analytics.Artifacts.List` are two beta organization analytics methods in the Anthropic Go SDK (anthropic-sdk-go). The Skills method requests GET /v1/organizations/analytics/skills and gives back pages of `anthropic.BetaAnalyticsSkillActivity`. The Artifacts method requests GET /v1/organizations/analytics/artifacts and gives back pages of `anthropic.BetaAnalyticsArtifactActivity`.

```go
client.Beta.Organization.Analytics.Skills.List(ctx context.Context, query anthropic.BetaOrganizationAnalyticsSkillListParams) (*pagination.PageCursor[anthropic.BetaAnalyticsSkillActivity], error)
client.Beta.Organization.Analytics.Artifacts.List(ctx context.Context, query anthropic.BetaOrganizationAnalyticsArtifactListParams) (*pagination.PageCursor[anthropic.BetaAnalyticsArtifactActivity], error)
```